# Worked example: three toml bugs and what a faithful port does with them

The run1-toml difference report, kept in Anthropic's code-migration-kit-with-claude-code repository, compared two TypeScript ports of `encoder.py` from Python toml 0.10.2: Translation A, written from a rulebook, and Translation B, a scratch baseline. The outputs below came from executing the Python original and a faithful extraction of A's string logic. Both ports were prettier-normalized first, with naming and formatting differences set aside.

**Case 1: an embedded control character.**

```
_dump_str('a\x01b')  →  "ax01b"    (Python and A)
```

Python drops the escape backslash. A reproduced the corruption through `_repr`, a helper it had to invent because the rulebook had no mapping for `%r`. B's `escapeString` emitted valid TOML. The verdict was "rulebook right" on posture. The acceptance gate is behavioral comparison against the original, so B's fix would make every control-character scenario differ in a way indistinguishable from translation errors. The report said the fix should ship as a flagged post-parity patch (Amendment 1).

**Case 2: a nested inline table.**

```
t = { a = { x = 1 }\n, b = 2 }    (Python and A)
```

The newline inside the inline table makes this invalid. B's `dumpInlineTable` omitted it and produced valid TOML, which the report called what the library should do. A still won under rulebook section S0, "translating, not improving": bug-for-bug first, fix after parity.

**Case 3: a leading control character.**

```
_dump_str('\x01')  →  IndexError        (Python)
_dump_str('\x01')  →  "01xundefined"    (A)
```

A should have thrown where Python throws, but JavaScript's out-of-bounds `parts[1]` gave `undefined`, which was concatenated into the result. B returned valid output, intentionally diverging from parity. The verdict was "both wrong". The rulebook lacked a rule for this index-access difference, so tsc let A's defect through unflagged (Amendment 2).